**Reference notes for people who extend Claude Code: version 2.1.353**

Claude Code can be extended with MCP servers, Mods and plugins, and it can be scripted with `claude -p`. Version 2.1.353 touched each of these.

*Skills from MCP servers.* This capability reached general availability in 2.1.353.

*App-only MCP tools.* A tool is app-only when it carries this marking:

```
_meta.ui.visibility: ["app"]
```

Mods call MCP tools through `$.mcp.call`, and the new `{ asApp: true }` option lets them call app-only tools. Such tools remain hidden from the model.

*JSON output.* The output of `claude -p --output-format json` gained `earlier_results`. When background work starts another turn, this field holds the answers of the earlier turns.

*Installing plugins in VS Code.* The extension accepts two forms of the install command, and both open the named plugin's install step:

```
/plugin install <plugin>@<marketplace>
/plugin install <plugin> --marketplace <source>
```

Developers setting up the extension should know that its "Anthropic Console" sign-in no longer creates an API key on most setups. The option labeled "Anthropic Console (API key)" creates one.

*Disabling plugins.* Running `claude plugin disable --all` leaves built-in plugins that are on by default as they are. A built-in plugin that an earlier run switched off can be turned back on with `claude plugin enable cc-plugin-<name>@builtin`.